Months of lead time before a grant notice is worth more than anything else on the list of opportunity channels in Anthropic's grant-rfp-writer skill, part of the Small Business plugin. The skill's `opportunity_sources.md` reasons that advance warning is the only way to prepare rather than react, and many agencies supply it through published forecasts. For federal discretionary grants themselves, filterable by agency, eligibility category and CFDA or Assistance Listing number, the file names Grants.gov.